**Q: Our third-party (3P) Claude Desktop deployment has only Code turned on, and we never set `desktopHome`. Will it stay that way?**

No. Where only Code is on and `desktopHome` is unset, the app turns on Unified Claude, and the timing depends on the version. Versions 4.4212.0 to 4.23118.1 turn it on from 12:00 PM PT on November 10. Claude Desktop v5.1231.0 (2026-11-10) changed this to wait until 12:00 PM PT on December 17, 2026. That release delayed the switch but didn't cancel it. To keep only Code, set `desktopHome` to `off` wherever your settings come from.